An engineering lead receives a privacy review and needs to see which problems are his to fix and which are already handled. The default Privacy Impact Assessment template in the pia-generation skill (Anthropic's privacy-legal plugin) records each risk in a row that answers this:

```markdown
| # | Risk | Likelihood | Impact | Mitigation | Status | Owner |
```

Likelihood and impact are each rated L/M/H. The mitigation is a specific control, the status is Done, Planned or Gap, and the owner is a named person. After the table comes an assessment of residual risk, meaning what remains after mitigations. The next section, data subject rights, has rows for access, deletion, correction, portability and objection, each stating whether the right can be exercised and how. The skill describes what needs mitigating, while engineering designs the fix.